The `models` list in Claude apps gateway's `gateway.yaml` can give each team a model id of its own for per-team billing on Amazon Bedrock. Each entry's `upstream_model` maps the id to the ARN of that team's application inference profile, a Bedrock resource tagged with the team. Put the served model's id, such as `claude-opus-4-8`, inside each team id so that the gateway's spend meter is able to price it.

```yaml
models:
  - id: platform-claude-opus-4-8
    upstream_model:
      bedrock: arn:aws:bedrock:us-east-1:123456789012:application-inference-profile/abc123
```